# Worked Example: A Pilot of Claude Desktop v4.4212.0 Behind a Gateway

An IT team with a third-party (3P) deployment moved a few macOS laptops to Claude Desktop v4.4212.0, released on 2026-10-29. Their profile set `coworkTabEnabled` to `false` on most laptops and left `desktopHome` unset.

**First launch.** The provider API keys that testers had saved in Setup were encrypted at this launch, because the laptops had secure storage. The team added a line to its rollback plan: versions below 4.29 cannot read these keys, so a rollback that far means entering them again, as does moving the app's data to another computer or account.

**A dev server.** A developer in Bypass permissions mode was asked to approve starting a dev server from `launch.json`. The release added this request for Auto and Bypass permissions modes where Claude Code's sandbox (the default on macOS, Linux and WSL) or deny or ask rules in managed settings limit shell commands.

**A refused request.** On a laptop with Cowork on, the gateway answered HTTP 402. Cowork showed "Billing issue" with no Try again button, where older versions said "Something went wrong".

**Two presses of Escape.** During a reply, a tester with focus in a file pane pressed Escape. The pane closed and focus went back to what had opened it. A second press stopped the reply.

**The deadline.** The team flagged one breaking change. At launches after 12:00 PM PT on November 10, 2026, their unset `desktopHome` would read as `standard`, opening Unified Claude with Cowork on despite `coworkTabEnabled` being `false`.